One message in Claude Cowork can request a filled offer, a candidate email, and a screenshare deck for a hiring finalist. With Claude given access to the folder of offer files, paste this wording: "Put together the offer package for our finalist. Fill out the offer fields for my review, draft a warm email to the candidate that sets up the call, and build a short HTML presentation I can screenshare on the offer call covering the role, the numbers, and why we're excited about them." Claude Academy gives this as its example offer-package prompt.